**Glossary: terms met when generating documents with Agent Skills**

These entries cover the Claude Messages API vocabulary for pre-built Agent Skills, which give Claude specialized expertise for tasks such as creating files.

**Skill entry.** One object in the request's `container.skills` list. For a pre-built Skill it carries `type`, `skill_id` and `version`, for example `{"type": "anthropic", "skill_id": "pptx", "version": "latest"}`.

**`"anthropic"`.** The `type` value that says the Skill is managed by Anthropic.

**`skill_id`.** The identifier that selects a Skill according to the file wanted. A spreadsheet calls for `xlsx`, a PDF for `pdf`, a PowerPoint presentation for `pptx` and a Word document for `docx`.

**`"latest"`.** A `version` value that points the request at whichever version of the Skill was published most recently.

**Progressive disclosure.** Loading a Skill in levels. Level one is the metadata, a name and description, through which Claude discovers what is available. Level two comes when Claude finds a Skill relevant to the task and loads its full instructions. In a presentation request to `claude-opus-5-6`, running the Skill's code to build the slides follows that second level.

**Bash sub-tool.** The part of the code execution tool through which a Skill's code is run. It explains why the result types below begin with `bash_`.

**`bash_code_execution_tool_result`.** The content block in the response that forms the outermost of three nested levels leading to a generated file.

**`bash_code_execution_result`.** The middle level, held inside that block.

**`bash_code_execution_output`.** The innermost items. Each has a `file_id` that identifies a generated file.